"Needs an eval before applying" is the label that the `/claude-api cost-optimize` workflow puts on every tradeoff lever when a project has no eval. Tradeoff levers exchange cost for intelligence: budgets, effort, model choice and multi-model architectures. The label is not attached to free wins for lack of an eval. Prompt caching, input-token hygiene, loop hygiene, output-token hygiene and batch processing lower Claude API spend without lowering output quality, so they remain safe to propose regardless.